**Conversations that fail just after midnight**

An app calling a Claude model with preserved thinking may see an ongoing conversation fail once the day rolls over. A likely cause is a system prompt containing the current date. The new date alters the content that precedes every existing thinking block, so those blocks turn invalid. The fix is to leave `system` with its original text and mention the new date in a message added at the end. The failure comes from the Claude Platform prefix check on thinking blocks.